The Agents API, the Sessions API and the Environments API are three beta APIs within the Claude API. The Agents API defines reusable, versioned agent configurations for Claude Managed Agents, Anthropic's managed agent infrastructure. The Sessions API runs stateful agent sessions in managed cloud sandboxes. The Environments API configures sandbox templates for those sessions. Their endpoints, in the same order, are:

```
POST /v1/agents
GET /v1/agents

POST /v1/sessions
GET /v1/sessions/{id}/events/stream

POST /v1/environments
GET /v1/environments
```